The MCPJam connector connects Claude to MCPJam projects, where Claude can launch evaluation runs to test MCP (Model Context Protocol) servers. Its Claude marketplace listing includes these tools for evaluation runs:

```
compare_eval_run
backtest_eval_run
backtest_eval_run_judge
cancel_eval_run
```

Two of the four names begin with `backtest_eval_run`, and the second adds the suffix `_judge`. Evaluation runs consume the organization's MCPJam credits or its configured provider keys.